**My Claude Managed Agents agent has five MCP servers configured. With restricted networking, do I really have to copy each server's domain into the allowlist?**

There is a shortcut. In an environment that uses `limited` networking (deny-by-default egress), set `allow_mcp_servers` to `true`. That permits the MCP server endpoints configured on the agent without your naming them in `allowed_hosts`, the environment's hostname allowlist.

```json
{
  "networking": {
    "type": "limited",
    "allow_mcp_servers": true
  }
}
```

You have to set it deliberately, since `allow_mcp_servers` defaults to `false`. Listing each of the five domains in `allowed_hosts` remains a valid alternative, but the flag saves you from writing them out.